**Where Claude Code looks for configuration**

Settings, hooks, skills, subagents, and rules that belong to one project need to sit in the folder Claude Code reads for project-scoped configuration. That folder is the `.claude` directory, placed at the root of the project as `.claude/`. Defaults that belong to you as a user, and not to a single project, go in `~/.claude/` instead.